Commerce brands that want their data collected in a single place and made available to Claude can find a plugin for that purpose in the Claude marketplace. Its name is Polar Analytics. The phrase that Polar uses for itself in the marketplace entry is "the trusted data layer for commerce brands," and the entry offers an "Add to Claude" link.